Watching an agent's responses arrive and stepping in before it finishes are both possible in Claude Managed Agents (beta). A developer can send events to a session, stream what comes back, and interrupt or redirect the work mid-run. On a session pursuing an outcome (a target scored by a grader), `agent.*` events such as messages and tool use show progress. All of this belongs to the session event stream.